The system prompts release notes on Claude Platform include a page for Claude Sonnet 5.6. It publishes the system prompt that this model uses on claude.ai and in the Claude apps. The page's stated scope is those two surfaces, and Anthropic hosts it at https://platform.claude.com/docs/en/release-notes/system-prompts/claude-sonnet-5-6 for anyone who wants to read the prompt.